Anthropic's Business Associate Agreement (BAA) comes with conditions for customers of Anthropic's HIPAA-eligible services, the only customers to whom it is available. As part of the BAA, they are subject to certain configuration requirements and to limitations on which features and integrations are available. Web search is one example of such a limit: the BAA would not apply to use of the web search functionality.